`PR Steward didn't start: it pushes commits to a pull request's branch` is a comment that Claude Code's PR Steward posts on a pull request opened by another service's bot. It means that PR Steward can't tell from GitHub that the bot created the pull request's branch or was the last to push to it. The comment can show up after a person pushes to the branch. Comment `@claude steward` if you want PR Steward pushing to that branch too.